Site supervisors at a construction firm keep an agent working through the day, compiling delivery logs from a supplier portal. When IT replaces a portal token at noon, the developer's script kills every active job and starts it again so that the new token gets used.

With vaults in Claude Managed Agents (beta), the kill-and-restart step is unnecessary. A vault stores an end user's third-party credentials, and a session references it by ID. The platform re-resolves credentials periodically, both while a session runs and over the vault's lifecycle. A rotated secret therefore reaches sessions already in progress, and archiving or deleting a credential takes effect in them too, all without a restart.

For credentials of type `mcp_oauth`, re-resolution does one more job: it refreshes the access token if that token has expired. Should the refresh fail, a `vault_credential.refresh_failed` event is emitted.